Product photos for an online shoe store already sit at web addresses, yet the job that writes alt text downloads each one, encodes it, and works out its format before calling Claude. The developer suspects that most of this code is unnecessary.

For pictures that have an address, the Claude Messages API offers the `url` source type. The image block points at the picture and doesn't carry its data. Anthropic's example block looks like this:

```python
image_block = {
    "type": "image",
    "source": {
        "type": "url",
        "url": "https://platform.claude.com/docs/images/vision-example.jpg",
    },
}
```

That example has no `media_type` field and no `data` field, both of which appear in the `base64` form. The store's Python job swaps in each photo's address and places the block in the user message's `content` list, followed by a text block asking for alt text. Supported formats are JPEG, PNG, GIF, and WebP.